**Q: Are all 400 errors on a Claude client-side fallback retry caused by a setting the backup model dislikes?**

No, there's one to treat separately. Client-side fallback is the beta SDK middleware that retries a refused request on the models you list. Its retry sends your original settings, so a 400 can mean that the fallback model doesn't accept one of them, with `speed: "fast"` a common example. For those errors, you give the named field another value or `null` on the fallback entry.

A retry can also fail with the 400 error `thread_fingerprint_mismatch`. For that one, follow client-side fallback's rules for message threads, which Anthropic's reference for the feature sets out.